**Can Claude cite anything I put in a document block? I stuffed key info into the title, and my PDF has some diagrams.**

No. With citations in the Claude API, Claude can cite only the text in the document block's `source`, the field holding the document's content. That rules out three things:

- the `title` field, even though Claude reads it
- an image, including an image inside a PDF, such as your diagrams
- a scanned PDF with no text in it

If you want the information in your title to be quotable, move it into the document's text inside `source`. Claude can still answer questions about images, but it can't provide quotes from them.